An on-call engineer for a travel-itinerary planner keeps getting paged with "agent crashed" alerts, yet most of those trips were planned without trouble. The alert fires whenever a helper agent shuts down for good.

The trigger is too broad. In Claude Managed Agents (beta), `session.thread_status_terminated` on the primary thread's stream means that a session thread, the place where one agent works, has terminated and accepts no further input. An unrecoverable error is one possible cause, but archiving the thread is another. An advisor thread, which appears under the reserved name `anthropic.advisor`, also terminates simply because its consultation ended.

So the planner should read the event as "this thread is closed to input" and not as proof of failure. It can leave out threads it archived itself and advisor threads before paging anyone. For the remainder, listing that thread's events gives the history to investigate.